**I'm new to the Claude API, and the answers I get are much longer than my app needs. How do I stop paying for all that text?**

Say in the prompt exactly what shape the output should take, and ideally include an example. This lowers output tokens without giving up quality. A ticket-triage prompt might end like this:

```
Reply with exactly two lines.
Example:
Category: billing
Summary: Customer was charged twice for one order.
```

Lowering `max_tokens` is not a substitute, since the model never sees that limit and the reply is just cut off. The output-shape technique targets the visible response. Reasoning length is a separate matter, controlled by the effort parameter on models that expose it.